Four weeks of continuous failures in existing conformance tests, measured on the latest stable release, put the tier of a Model Context Protocol (MCP) SDK at risk. A single failing test is enough for a possible move from Tier 1 down to Tier 2, while a move from Tier 2 down to Tier 3 takes failures in more than 20% of the tests. The MCP SDK tier rules call such a downgrade tier relegation.